A role ID and a file holding the role's `secret_id` are what a self-hosted Claude Managed Agents server needs for AppRole login to HashiCorp Vault. They go in `secret_store.approle.role_id` and `secret_store.approle.secret_id_file`. If Vault mounts the method somewhere other than `approle`, set `secret_store.approle.mount_path` as well. A deployment in which another process, for instance Vault Agent, maintains a current token on disk can give that file's path in `secret_store.token_file` instead. These settings apply only with `secret_store.type: hashicorp_vault`, which allows exactly one login method.